**No uptime commitment, whichever model handles the request**

Anthropic may modify or discontinue its tunnel to private Model Context Protocol servers at any time, and it commits to no uptime, support or continuity for it. Those terms are the same for a request to `claude-sonnet-5-6` as for one to `claude-opus-4-8`, because maturity does not vary across the model lineup. The feature is MCP tunnels on Claude Platform, and all models have it in research preview, with none further along.